**Does Revoke on a connect token act like a kill switch? Claude Enterprise MCP tunnel.**

Only for new connections. A connect token is the credential that a cluster or host uses to connect your MCP tunnel to Anthropic. Once an Owner selects **Revoke** in the token's three-dot menu under **Connect tokens**, nobody can open a new connection with it. Connections that were already open stay up and end within about 5 minutes in normal conditions, or within 1 hour during an outage of Anthropic's token check.

Don't wait for those connections to end before you continue the leak response. Your own clusters or hosts that use the revoked token also disconnect until each one gets a new token.